**Q: Claude Code quits the second I launch it on my work laptop and says it can't read some policy. What's going on?**

Your organization deploys managed settings, the policy administrators set for Claude Code. One of the deployed sources exists but couldn't be read, for a reason such as an I/O error, and no other admin source supplies a policy. Claude Code exits at startup rather than run without whatever policy that source may carry:

```text
Unable to read managed policy settings.
This machine may require organization login enforcement, but the policy file failed to load.
Contact your administrator.

Detail: <source>: <reason>
```

The final `Detail:` line names the source and the reason. On v2.1.285 and later, a read that the operating system denied doesn't cause this exit.